**Q: We're on an Enterprise trial and I need a higher usage limit. Is there a way to ask for one from inside Claude Code?**

Use the `/usage-credits` command. Claude Code 2.1.248 (August 27, 2026) added it for three kinds of organization: Enterprise organizations billed through AWS Marketplace, self-serve Enterprise, and Enterprise trials. An Enterprise trial like yours is covered by that list.

The command lets a member request a higher usage limit from their admin. What it produces is a request, and the person it goes to is your organization's admin. Colleagues at an AWS Marketplace-billed or self-serve Enterprise organization got the same command in that release. If you aren't sure your installation includes it, `claude --version` shows the installed version.